Outreach's listing in the Claude marketplace makes a claim about how the platform works and what it delivers. The stated method is embedding agentic AI across every revenue workflow. From that, the listing says, Outreach increases sales productivity, boosts pipeline, and gives leaders the visibility and predictability they need to grow revenue at scale. These outcomes are claims made on the plugin's page on claude.com.